`code_execution_tool_result` is a content block type in the Claude Messages API (`POST /v1/messages`). When it is sent back in a user message, it has a `tool_use_id` string, an optional `cache_control`, and a `content` object. That object takes one of three types: `code_execution_tool_result_error`, `code_execution_result` or `encrypted_code_execution_result`.

```json
{
  "type": "code_execution_tool_result",
  "tool_use_id": "TOOL_USE_ID",
  "content": {
    "type": "code_execution_result",
    "stdout": "42\n",
    "stderr": "",
    "return_code": 0,
    "content": []
  }
}
```